**Q: If I rerun setup with a setup token on my Claude Enterprise MCP tunnel (Docker Compose), do I get a brand-new CA each time?**

No. The setup component keeps a certificate authority (CA) that it finds in `data/`. So when setup fails, keep `data/`, correct the setup error, and run the same command again from the deployment directory:

```bash
(
  printf 'Setup token: '; read -rs API_TOKEN; echo
  export API_TOKEN
  docker compose run --rm -T -e API_TOKEN setup </dev/null
)
```

Paste the Owner's setup token at the prompt. Setup writes its CA and the proxy's server certificate to `data/` and adds the CA through the tunnel certificate API, which is in beta. Success shows as a log ending in `init completed successfully`. Have an Owner revoke the setup token as soon as setup passes.